**Decision guide: writing path entries for srt on Windows**

Filesystem entries in Anthropic Sandbox Runtime (srt) on Windows (alpha) become ACEs, the access control entries on NTFS files and folders. The form of an entry determines what it covers.

**To cover a whole subtree, name the directory.** Directory targets are supported, and their ACEs inherit to everything below.

**To match several existing paths, use a glob pattern.** srt expands patterns to concrete paths when `initialize()` runs. A path that matches but appears later is not covered.

**Check where the pattern starts.** It is walked from the literal directory it begins with, and that can be a drive root or the root of a share:

```
C:\Users*\.ssh\*
\\server\share\*.pem
```

A `**` placed right below such a root lists the whole volume.

**If a name contains square brackets, look for wildcards in the entry.** Without `*` or `?`, the characters `[` and `]` are simply part of the name. Inside a pattern they are read as a character class, as on the other platforms, and srt also expands the pattern beneath a folder that has the brackets in its name.

**If entries overlap, think about the real location.** When srt ranks rules against each other, it decides whether one path lies beneath another by how both resolve on disk. Links, junctions, 8.3 names and letter case have no effect on the outcome. UNC paths are handled differently: they are compared as spelled, whatever their case.